Ten turns after a conversation was summarized, a Python app calling the Claude API is still sending the signed summary block at the top of its history. Each of those ten calls has to opt in to the same beta as the original summary request did. The rule follows the block: any request carrying it needs the header. For on-demand compaction, that header is `compact-2026-09-04`, and the Python SDK accepts it on `client.beta.messages.create` as `betas=["compact-2026-09-04"]`.